Enablement, such as a replay of the company workshop or a targeted session, is usually the fix when one group's active-member count in Claude Enterprise is flat because its members don't know Claude exists or haven't been trained to use it. A settings change is usually not the answer in that situation. The same low count calls for the opposite interpretation if the team once had access and stopped coming back.